# When a shared Claude plugin arrives on, and when it arrives off

On Claude Team and Enterprise plans, the author of a plugin can give it to colleagues with **Share**. Whether the recipient can use it right away depends on the plan, on what the plugin contains, and on the path by which it reached them.

The Team plan has the simplest rule: whatever is shared stays turned off until the recipient turns it on.

The Enterprise plan looks at the contents. A plugin that holds more than one skill stays off, and so does a plugin with commands, agents, hooks or connectors. The path matters too. Enterprise organizations where an Owner has turned on **Share with groups** let a member share with a user group, and anything that a person receives only by way of such a group stays off until they enable it.

One Enterprise case can arrive already on: a skill shared on its own with a person the sharer names. This holds even where the sharer's list displays that skill as a plugin. Two conditions must both be met. Security scanning has to be on for the organization, and the skill's scan has to pass with no warning. The notice that the recipient sees in claude.ai then says that the skill is on, and they are free to turn it off.

For every share that arrives off, the recipient opens the plugin and turns it on. If the plugin contains something that runs on the recipient's own computer, such as a hook or a local MCP server, Claude asks for their confirmation first.